**Decision guide: session budgets or task budgets?**

Claude Platform has two features with "budget" in the name, and they do different jobs. Which API you build on settles the choice.

| | Session budgets | Task budgets |
| --- | --- | --- |
| API | Claude Managed Agents | Messages API |
| Unit | US dollars, written in cents | Tokens |
| Nature | Hard cap enforced by the platform | Advisory; the model uses it to self-regulate |
| Scope | A single session | One agentic loop |

If your application calls the Messages API, session budgets are not available to it, and task budgets are the feature to use instead. If you need a platform-enforced dollar ceiling on an agent's session, you want a Managed Agents session budget.

Before committing to session budgets, check three conditions.

**Release status.** Session budgets are in beta for all Managed Agents models, and requests need the beta header `managed-agents-2026-04-01`.

**Platform.** They are offered on the Claude API, on Claude Platform on AWS, and on Claude Models on Google Cloud (Anthropic managed).

**Data handling.** Managed Agents is not eligible for zero data retention (ZDR), with one exception: self-hosted Managed Agents under Legacy ZDR. Sessions are stateful resources, and a transcript stays until you delete it. Managed Agents is not eligible for HIPAA either, and that holds for every sub-feature, budgets included. These terms apply to the `/v1/agents`, `/v1/sessions` and `/v1/environments` endpoints.